**Recipe: carrying one Claude beta name from Python to other tools**

You have a Python call that uses the Claude API's context editing beta, and colleagues want to repeat the setup in other languages and from a terminal. The beta's name, `context-management-2025-06-27`, is the string they all need.

**Start from the working call.** In the Claude Python SDK the request goes through `client.beta`, the namespace for beta features, and the reply is read from `response.content`:

```python
client = Anthropic()

response = client.beta.messages.create(
    model="claude-opus-5-6",
    max_tokens=1024,
    messages=[{"role": "user", "content": "Hello, Claude"}],
    betas=["context-management-2025-06-27"],
)

print(response.content)
```

**Notice that `betas` is a list.** It holds a single element here. Enabling a further beta means adding another element, in the shape `betas=["feature1", "feature2"]`, where the two names are placeholders.

**Translate the list for other SDKs.** Four more Claude SDKs also take several betas as one list:

| SDK | Two betas |
| --- | --- |
| TypeScript | `betas: ["feature1", "feature2"]` |
| Ruby | `betas: ["feature1", "feature2"]` |
| PHP | `betas: ['feature1', 'feature2']` |
| C# | `Betas = ["feature1", "feature2"]` |

**Move to the command line.** The Claude Platform CLI receives beta names through the `--beta` flag, so context editing becomes `--beta context-management-2025-06-27`. For more than one beta there are two accepted styles. One flag can carry comma-separated names, as in `--beta feature1,feature2`, or the flag can appear once per name, as in `--beta feature1 --beta feature2`. A shell script that appends options in a loop suits the second style.